# Decision Guide: How the product-legal Cold-Start Interview Branches on What You Bring

Running `/product-legal:cold-start-interview` starts the setup interview for the product-legal plugin in Anthropic's claude-for-legal repository. Two things that product counsel may or may not have change the path Claude is instructed to take.

## Do you have a framework, a calibration table or past memos?

Claude asks this before the structured questions of Part 2, the review-process part.

- **If yes,** paste the contents or give a file path. Claude's instructions are to read the material, pull out the categories, the house format and the P0/FYI cuts (the line between launch blockers and items that only merit a note), confirm the findings with you, and drop the detailed questions that the material already answers.
- **If no,** say "no" and Claude asks the questions one at a time. Among them are the intake questions: which tracker holds launches (Jira, Linear, Asana or a spreadsheet), whether product managers bring you in or you discover launches on the launch calendar, and whether your usual lead time is enough.

The "no" path has an extra step. When neither a framework nor past reviews were uploaded, Claude closes Part 2 by offering to turn your categories, risk calibration and house format into a standalone launch review framework that you can maintain, circulate or give to a new hire.

## Is your launch tracker connected?

This matters in Part 4, where Claude asks for ten recent launch reviews as seed documents, the examples it learns your calibration from. The skill wants your own write-ups of worries and approvals, not product requirements documents (PRDs).

- **If Jira, Linear or Asana is connected,** Claude searches for tickets that have legal review comments or a "legal review" status and pulls the last 10-15.
- **If not,** point Claude at a folder or a few documents.